**How to build a Claude-based eval grader in Python**

These steps follow the Claude Cookbook recipe "Building evals" (March 3, 2024). They assume a Python API `client`, a `MODEL_NAME`, a list `eval` of questions that each have a `golden_answer` (the description of a correct answer), and a list `outputs` of the completions to grade.

**1. Write the grader prompt.** The function tells Claude that it will receive an assistant's answer and a rubric, wraps each in its own tag, and returns one user message. It asks for reasoning first, in `<thinking>` tags, and for the label second, in `<correctness>` tags.

```python
def build_grader_prompt(answer, rubric):
    user_content = f"""You will be provided an answer that an assistant gave to a question, and a rubric that instructs you on what makes the answer correct or incorrect.
Here is the answer that the assistant gave to the question.
<answer>{answer}</answer>
Here is the rubric on what makes the answer correct or incorrect.
<rubric>{rubric}</rubric>
An answer is correct if it entirely meets the rubric criteria, and is otherwise incorrect.
First, think through whether the answer is correct or incorrect based on the rubric inside <thinking></thinking> tags. Then, output either 'correct' if the answer is correct or 'incorrect' if the answer is incorrect inside <correctness></correctness> tags."""
    messages = [{"role": "user", "content": user_content}]
    return messages
```

**2. Call Claude and keep only the label.** The thinking is ignored, and a reply without the tags raises an error.

```python
import re

def get_completion(messages):
    response = client.messages.create(model=MODEL_NAME, max_tokens=2048, messages=messages)
    return response.content[0].text

def grade_completion(output, golden_answer):
    messages = build_grader_prompt(output, golden_answer)
    completion = get_completion(messages)
    pattern = r"<correctness>(.*?)</correctness>"
    match = re.search(pattern, completion, re.DOTALL)
    if match:
        return match.group(1).strip()
    else:
        raise ValueError("Did not find <correctness></correctness> tags.")
```

**3. Compute the score.** Grade each output against its question's golden answer, then report the percentage of 'correct' labels.

```python
grades = [
    grade_completion(output, question["golden_answer"])
    for output, question in zip(outputs, eval, strict=False)
]
print(f"Score: {grades.count('correct') / len(grades) * 100}%")
```